A fan wiki for a fantasy series checks 30,000 articles against its canon guide. The guide is long, and it sits unchanged at the top of each request, followed by one article. To save money, the maintainer is about to trim the guide by hand.

Two Claude Platform features work together here. The Message Batches API processes the checks asynchronously at half the standard price. Prompt caching caches a prompt prefix, meaning the opening part of a prompt, and it can be used inside a batch. Caching a prefix shared across a batch's requests reduces cost and latency.

The maintainer keeps the full guide as the common prefix, places each article after it, and uses prompt caching on the guide. Cache hits in a batch are best effort, because requests can run concurrently and in any order, so the budget should not assume that every request hits the cache.